Code that drops a claude.ai project from its records whenever a tagging request says "not found" can discard a project that still exists. One protected with trusted devices, for instance, answers with the same status as a deleted one. So do projects owned by other organizations and those that claude.ai makes for its own features, and there are further cases beyond these. That status is the `404` error of the Admin API for project tags, the beta feature that lets eligible Claude Enterprise organizations label projects for usage and cost reports.